**Does Claude's server-side compaction accept my own instructions, or is the token trigger the only thing I can configure?**

Custom `instructions` are available. Server-side compaction summarizes a conversation inside the Claude API, and you enable it with the `compact-2026-01-12` beta and a `compact_20260112` edit in `context_management`. Beyond the trigger, it has two other options: custom `instructions` and `pause_after_compaction`.

The trigger itself has a lower limit. Its `input_tokens` threshold must be at least 50,000 tokens, so 100,000 is valid and 30,000 is too low. This is the mechanism that the TypeScript and Ruby tool runners use for automatic compaction in the SDK versions for API version `2026-10-21`, where client-side compaction is removed.